**The second-run requirement**

The second-run requirement in `/claude-api hillclimb` covers one specific result: the train score went down while the test score went up. Train is the set of eval cases read while iterating on the Claude-powered app, and test is the set that measures the final result. At low rep counts, meaning few repeated runs of the cases, this split is treated as noise. The change stays only if another run produces the same pattern.